Leo has Claude experiment in a separate git checkout of his game project. When the experiment ends, he worries that the cleanup will delete edits he hasn't saved elsewhere, so he copies the folder by hand every time.

Claude Code 2.1.327 (November 17, 2026) changed `ExitWorktree`, the tool for leaving a git worktree, to ask before removing a worktree that may hold unsaved work. In an ordinary interactive session, Leo gets the question and decides.

When asking isn't possible, the removal is refused. That covers don't-ask mode and sessions with nobody to answer. There are three exceptions: an allow rule, auto mode or bypass permissions mode can allow the removal. If Leo runs in auto or bypass permissions mode, or has a matching allow rule, he shouldn't count on the refusal to protect his edits.